**Skills for repeatable workflows in Claude**

A skill in the Claude app is a reusable bundle of instructions, templates and preferences, made from a workflow that a user has refined. Skills eliminate repetitive explanations and keep outputs consistent for tasks done regularly. For user feedback analysis, Claude can help create the skill on request. It would capture where the data is pulled from, the analysis methodology and the preferred structure of the output.